Skill IDs in the Claude API are not guaranteed to keep today's shape, since both their format and their length may change over time. Code that downloads a skill version's zip archive should therefore not depend on a fixed ID pattern or size. The ID, which uniquely identifies the skill, is passed as the string path parameter `skill_id` of the beta Download Skill Version Content endpoint, `GET /v1/skills/{skill_id}/versions/{version}/content`.